During code review at a craft brewery, a pull request adds a raw HTTP loop in Python to follow the agent that plans fermentation schedules. The reviewer asks who will own the timeout and retry logic.

For Claude Managed Agents, the preferred route is the SDK, which has a call for each way of reading session events:

- `client.beta.sessions.events.stream()` reads the real-time Server-Sent Events (SSE) stream.
- `client.beta.sessions.events.list()` reads the paginated event list, for polling.

Both sit in the SDK's `beta` namespace, and both handle timeout and retry sanely.

If the author keeps the raw loop, he takes on a job himself: enforcing a wall-clock deadline. The timeouts in `requests` and `httpx` are per-chunk read timeouts that reset with each arriving byte, so the loop needs its own total time limit and a way to cancel a request that overruns it.